Dariela builds a tool for a boiler maintenance crew that reads photos of pressure gauges. She keeps writing longer descriptions of how an answer should look, and she wants to show worked cases instead. The Claude Messages API supports this through few-shot prompting, which means placing solved examples before the real question. With images, each example is a `user` turn holding an image block and a question, followed by an `assistant` turn holding a text block with the correct answer. The last `user` turn carries the real photo and the same question. The Claude Cookbook notebook on vision best practices (published May 8, 2024) uses this alternating layout in Python with `claude-opus-5-5`. It cautions that few-shot prompting with images doesn't always work, so Dariela tests it on her own gauges.

```python
import base64
from anthropic import Anthropic

client = Anthropic()

def ask(path):
    with open(path, "rb") as f:
        data = base64.b64encode(f.read()).decode("utf-8")
    return {
        "role": "user",
        "content": [
            {"type": "image", "source": {"type": "base64", "media_type": "image/png", "data": data}},
            {"type": "text", "text": "What pressure does the gauge show?"},
        ],
    }

def answer(text):
    return {"role": "assistant", "content": [{"type": "text", "text": text}]}

message_list = [
    ask("gauge_20.png"), answer("The gauge shows 20 psi."),
    ask("gauge_45.png"), answer("The gauge shows 45 psi."),
    ask("gauge_today.png"),
]
response = client.messages.create(model="claude-opus-5-5", max_tokens=2048, messages=message_list)
```